Images sent to the Claude API's Create a Message endpoint are subject to a size limit on their longest side. If any image goes over it, the request is refused with status 400. Before retrying, take every image named in `paths` and either drop it or shrink it until both width and height fit within `max_side_length_pixels`. The value of `error.details.error_code` for this refusal is `image_dimensions_too_large`.